**Each file I send Claude has a name and a date as well as its text. How do I keep those labels from blending into the body?**

Give the labels their own XML tags. Wrap each file in a `<document>` element, put the file name in a `<source>` subtag, and put the text in a `<document_content>` subtag. Any other metadata, such as your date, gets a further subtag:

```xml
<document index="1">
  <source>annual_report_2023.pdf</source>
  <date>{{REPORT_DATE}}</date>
  <document_content>
    {{ANNUAL_REPORT}}
  </document_content>
</document>
```

Here `<date>` is just an illustration of an extra metadata tag, named to describe its content. The structure separates what a document says from information about it, which makes multidocument prompts clearer for current models, including Claude 4.6 and later and Claude Haiku 4.5.